Handsontable Skills, the Claude plugin for Handsontable DataGrid and HyperFormula, appears in the Claude marketplace under two categories: Code and Databases. Its developer tier is Verified. According to the marketplace, "Verified plugins come from developers whose identity Anthropic has verified," so the label on Handsontable Skills is a statement about the identity of the developer behind it.